# Trace: one session, one crash, one restart

This illustrative trace follows a Python client for Claude Managed Agents (`client.beta.sessions` in the `anthropic` SDK). The client uses the reference custom tool loop, the asynchronous loop intended for clients with real users. A custom tool is a tool that the client executes itself before reporting a `user.custom_tool_result`.

**Step 1.** The client sends a `user.message` asking the agent to rebuild a search index, and only then starts the loop. The order matters: the loop's first action is to read the session history, and it ends at once if the last turn there is over.

**Step 2.** An `agent.custom_tool_use` event for `rebuild_index` arrives with `evaluated_permission` set to `ask`. The operator approves, and the client sends a `user.tool_confirmation` with `"result": "allow"`, which the server processes.

**Step 3.** `rebuild_index` starts. Halfway through, the process is killed.

**Step 4.** A new process starts the loop on the same session. Its memory is empty, which is fine, because the loop takes each call's state from the session's own events. That design is what lets it reconnect or restart.

**Step 5.** The allow from step 2 is the first processed confirmation for the call, so it stands as the decision although an earlier run sent it. One from another client would count equally. So would one from a script able to use an API key, a Claude API access token or a self-hosted worker's cloud credentials, which is why scripts must not be able to reach those.

**Step 6.** `rebuild_index` runs a second time, since a tool that was running when the process died is executed again. The function has to be safe to repeat, here on top of a half-built index.